`ccr_agent_proxy_rule_updated` is the Claude Compliance API activity (`GET /v1/compliance/activities`) for an update to an agent proxy rule, which decides what happens to a session's matching outbound requests. An update replaces everything the rule matches and does, so `hosts` holds the rule's set of host name patterns after the update rather than a diff. Patterns are in canonical form: lowercase, with internationalized names in their ASCII encoding. At most 100 entries are included, and `hosts_truncated` indicates when the configured set is larger.